**Doesn't the Anthropic SDK talk to Entra for me?**

*I thought I could hand it the path in `AZURE_FEDERATED_TOKEN_FILE` and be done.*

Not when your federation issuer is the Entra tenant. An AKS pod on Entra Workload Identity makes a two-hop exchange, and the work is split.

The first hop is yours. Your code, or the Azure Identity library, redeems the Kubernetes-projected token in that file for an Entra access token.

The second hop is the SDK's. Give it `identity_token_provider` (the Python name) to supply the Entra token, and it exchanges that token at `POST /v1/oauth/token` and runs the refresh loop.

Presenting the projected token to Anthropic directly is a separate path that registers the cluster's OIDC issuer instead of the tenant.